**When PowerShell rejects the gateway verification commands**

Typing `curl` in Windows PowerShell invokes `Invoke-WebRequest`, which refuses flags such as `-s` and `-X POST`. The fix is to call `curl.exe` by its full name:

```powershell
curl.exe -s -X POST https://claude-gateway.internal.example.com/oauth/device_authorization | jq
```

This matters when testing Claude apps gateway, the self-hosted SSO gateway for Claude Code, before handing its URL to developers. That test has three parts, which together prove a real user can authenticate: retrieving the discovery document with curl, requesting a device authorization with curl, and finishing the sign-in in a browser.